**Sequence: from the connector check through Part 1 of the commercial-legal cold-start interview**

The cold-start-interview skill sets up the Commercial Counsel plugin (`commercial-legal`) in Anthropic's claude-for-legal repository. After asking who will use the plugin, it directs Claude through these stages.

1. **Connector check (Part 0).** Claude explains that the plugin can work with CLM (contract lifecycle management) systems like Ironclad or Agiloft, e-signature like DocuSign, document storage in Google Drive, SharePoint or Box, and Slack. File access alone is enough for core features, and a feature lacking its connector reverts to a manual route rather than failing silently.

2. **Practice setting (Part 0).** One early question offers five answers: solo or small firm with no hierarchy, midsize or large firm, in-house, government/legal aid/clinic, or none of these. It determines how Part 3, on escalation, branches. The answer is stored as `**Practice setting:**` under `## Who we are`.

3. **Recording to the config.** Claude writes `## Who's using this` and `## Available integrations` immediately after `## Who we are`, and updates `## Outputs` so the work-product header is conditional on the user's role.

4. **What the company does (Part 1, "The team," 2-3 minutes).** The skill ranks this as the most important context. The user may paste a link to the company website, its "about" page, its Wikipedia article or its latest 10-K. A single sentence also works: what is sold, to whom, and whether through direct sales, channel, marketplace or subscription.

5. **Who the team is.** Claude asks for the company name and entity type, the size of the contracts team, and who the general counsel is.

6. **What comes through the door.** The questions cover rough volume, contract mix, whose paper is used, whether negotiation is light, heavy or effectively clickthrough, and the time from first draft to signature.

Part 1 is meant to be conversational, one cluster of questions at a time.